**Q: What does the Claude API do with a `thinking` block that the model I'm calling now can't read? I figured I'd have to strip those out myself or the call would be refused.**

The call isn't refused. When you replay a `thinking` block, the Claude API runs a model check, which asks whether the current model reads blocks from the model that wrote this one. That check has no error setting. As of 2026-09-03, a block that fails it is dropped from the call and the request proceeds. Sending Claude Fable 5.1's blocks to Claude Fable 5 is one such case. With the beta header on, each dropped block is reported like this:

```
{"type": "thinking_dropped", "reason": "model_binding_mismatch", "path": ...}
```

Your `messages` array is not edited, and keeping those blocks in it lets Claude Fable 5.1 read them again if the conversation returns to that model.